A **Desktop app** OAuth client in Google Cloud is what Claude Desktop on third-party inference uses to sign users in to Google's remote MCP servers. An admin creates it in the Google Cloud Console by opening **APIs & Services → Credentials**, choosing **Create credentials → OAuth client ID**, and selecting **Desktop app** as the application type. Google then shows two values to copy: the **Client ID**, ending in `.apps.googleusercontent.com`, and the **Client secret**, beginning with `GOCSPX-`.